**Code review: moving Claude Code runner settings into server-managed settings**

*Proposed change.* The author wants to deliver this block to the whole organization through server-managed settings, so that `claude -p` commands in self-hosted runner sessions can use `--nested-model-access` despite the forced login:

```json
{
  "forceLoginOrgUUID": "xxxxxxxx-xxxx-xxxx-xxxx-xxxxxxxxxxxx",
  "allowNestedModelAccessUnderForceLogin": true
}
```

*Comment 1: the content is right and the destination is wrong.* This JSON is what a runner host restricted to one organization carries in `managed-settings.json`. Claude Code ignores `allowNestedModelAccessUnderForceLogin` in server-managed settings, and also in the HKCU registry. It has to go in the MDM policy when the machine has one, otherwise in a managed settings file, or in the helper's output when a `policyHelper` supplies the machine's settings.

*Comment 2: the audience is too wide.* Please limit the key to runner hosts. Because any program on a machine can pose as the runner, a value of `true` means that `forceLoginOrgUUID` and `forceLoginMethod` stop being a security boundary there. Developer laptops should keep the default, which is unset.

*Comment 3: version.* The runner hosts need Claude Code v2.1.327 or later. The key also covers hosts that set `forceLoginMethod` to `"claudeai"`.

*Comment 4: leave the endpoint pins where they are.* The description also proposes moving our managed `env` values. Some of them are pins, the endpoint values that `allowedProviders` compares with a session's value. Our machines set that list in their own managed settings file, so only `env` blocks in the machine's own administrator sources count. Server-managed `env` values count only when server-managed settings alone set a list.